# Decision guide: granting a service account a workspace role in the Claude API

Three questions come up when an organization administrator gives a service account access to a workspace through the Claude API's beta organization endpoints.

## Which endpoint?

There are two, and the outcome does not depend on the choice. `POST /v1/organizations/service_accounts/{service_account_id}/workspaces` (Add Workspace To Service Account) addresses the membership from the service-account side. `POST /workspaces/{workspace_id}/service_accounts` is its mirror on the workspace side. Either one creates the same membership, so a script that loops over workspaces for one service account can use the first form without any difference in result.

## Which role?

With Add Workspace To Service Account, the request body names the target in `workspace_id` (a tagged workspace ID) and the role to assign there in `workspace_role`. Four roles are available, defined by the type `BetaNoBillingWorkspaceRole`:

- `workspace_admin`
- `workspace_developer`
- `workspace_restricted_developer`
- `workspace_user`

The role `workspace_billing` exists for workspaces, but it is not an option, since service accounts cannot hold it.

## New grant or role change?

One call handles both. When the service account is already an explicit member of that workspace, the role in the request replaces the role it had. Moving an account from `workspace_admin` to `workspace_developer` takes a single request with the new value.

The implicit membership is a separate case. Every service account has one in the default workspace when no explicit membership exists. It is flagged with `implicit: true` in the membership object, comes with the role `workspace_user`, and cannot be removed.